With `max_tokens` at 8,000 and no interleaved thinking in effect, a Claude API extended thinking request can carry a thinking budget anywhere from 1,024 to 7,999. A budget of 8,000 fails because equality isn't allowed, and 1,000 fails because it sits under the 1,024 minimum. Each failure comes back as a 400 `invalid_request_error`. The field that holds this number is `budget_tokens`, inside `thinking`. Extended thinking is the deprecated fixed-budget setting for earlier Claude models, and interleaving means thinking after tool results. The comparison against `max_tokens` applies only while interleaving isn't in effect.